**Worked example: pricing a fast mode workload on Claude Opus 4.8**

Suppose that a team sends fast mode requests to Claude Opus 4.6. Fast mode is Anthropic's option for running a Claude model faster than its normal speed. Anthropic's changelog of May 28, 2026 said that fast mode for Opus 4.6 was deprecated and that those requests need to go to Opus 4.8 or Opus 4.7, so the team estimates what a move to Opus 4.8 would cost.

The rates announced that day for fast mode on Claude Opus 4.8 were:

| Token type | Price per million tokens |
|---|---|
| Input (text sent to the model) | $10 |
| Output (text the model generates) | $50 |

Assume that the workload uses 3 million input tokens and 600,000 output tokens.

1. The input costs 3 × $10, which is $30.
2. The output costs 0.6 × $50, which is also $30.
3. The total comes to $60.

The two halves of the bill match even though the output is only a fifth of the input volume, because each output token is priced at five times an input token. Anthropic said that these rates were a third of what fast mode cost on earlier models, or three times less expensive.

For that $60, the team gets Opus 4.8 running at what Anthropic stated is 2.5 times its normal speed. Two conditions applied on the announcement date: the feature was a research preview, and it was available only on the Claude API.